**Logging the chats a project delete touched**

*Plan: call Delete project on a new projects experience project, parse the affected chat IDs from the response, and log them. Which field holds them? (Compliance API, Claude Enterprise.)*

No such field exists, because the delete response does not name the chats it affects. You also can't predict them from project membership: they can be in any project, or in none. Work from the project's owner instead, and do it before deleting. Call List chats with the owner's ID in `user_ids[]` and leave `project_ids[]` out:

```
GET /v1/compliance/apps/chats?user_ids[]={user_id}
```

Export the chats you must keep with Get chat messages, along with the project's sessions and attachments. The chats at risk are those of an upgraded classic project and those the owner opened from a Cowork session that the delete removes.